An IT manager at a publishing house on a Claude Enterprise plan wants four senior designers to be able to publish and retire the company's brand styles at claude.ai/design.

The Claude Design Admin permission covers this. In standalone Claude Design, it lets users publish a design system across the organization, set the organization default, and delete a design system. To grant it:

1. Go to Organization settings > Roles and create or edit a custom role.
2. In the "Admin permissions" tab, find Claude Design Admin under Product admin and set it to "Can manage."
3. Assign the role to a group. Users in that group inherit the permission.
4. Set each user's role to "Custom."

The permission applies only to the standalone app and gives no power to share, set as default, or delete design systems created in Artifacts.